**I'm new to writing prompts for Claude Code and never know which input checks to spell out. What does Anthropic's example ask for when it has Claude Code build a user API?**

The sample REST API prompt in Anthropic's guide "Scaling agentic coding across your organization" names five validation requirements. Email addresses must be checked for format with a proper regex (a regular expression, or text-matching pattern). All inputs get required-field validation. Data types are validated and length constraints enforced. Duplicate emails are prevented. Finally, the password and its confirmation must match during registration.